A short, readable failure like the following is possible with the `ant` CLI when a Claude Managed Agents agent ID does not exist:

```text
GET "https://api.anthropic.com/v1/agents/<id>": 404 Not Found
Agent not found.
```

The second line is the error response's `error.message` field, printed unquoted in place of the full body. Two flags on `ant beta:agents retrieve` produce it, `--transform-error error.message` and `--raw-output`:

```bash
ant beta:agents retrieve --agent-id <id> --transform-error error.message --raw-output
```

If the transform matched nothing, the whole response body would be printed instead.